A two-person health startup and a large hospital group rarely share a vendor, yet the founder of one and the operations chief of the other are asking the same thing over coffee: is there an AI assistant meant for organizations of their size that would cut the paperwork eating their staff's days? Anthropic's healthcare solutions page, at claude.com/solutions/healthcare, addresses both of them. It presents Claude as a "thinking partner" for teams ranging "from health startups to enterprise organizations." Anthropic's claim is that Claude helps healthcare organizations move faster without sacrificing accuracy, safety, or compliance, and it sums up the intended result as "Less administrative work, more time with the people you serve." Either of them can follow up through the page's two entry points, "Get started" and "Contact sales."